A Claude Code slash command file holds two things: a few settings and the prompt that Claude follows. In the examples from the command-development skill of the plugin-dev plugin, the settings sit first, fenced by `---` lines, and the Markdown prompt follows. The settings describe the command (`description`), list its tools (`allowed-tools`), pick a model (`model`) or name its arguments (`argument-hint`). This opening block is the YAML frontmatter, shown here from `/test-file`:

```markdown
---
description: Run tests for specific file
argument-hint: [test-file]
allowed-tools: Bash(npm:*), Bash(jest:*)
---

Run tests for $1:
```